An unauthenticated chat endpoint is the reason to limit what an agent can touch, and one way is a container that can run bash and use files for calculations but cannot make outbound network connections. The setting is `networking: limited` combined with an `allowed_hosts` list left empty, and specific APIs become reachable once their hosts are added to that list. It is found in `environments/financial-assistant.yaml` of the Claude Managed Agents × CopilotKit finance assistant quickstart.